How long is a transcript kept when a Claude Managed Agents (beta) session includes workflow runs, the executions of agent-written multi-agent programs? It persists until you delete it, as sessions are stateful resources. The feature's eligibility status for zero data retention, abbreviated ZDR, is "not eligible." Self-hosted Managed Agents under Legacy ZDR is excepted from that status.